Ski-resort guests ask a concierge agent about lift openings and snowfall, and lately its answers contain nothing current. The logs are clean. A second agent, whose definition explicitly lists an online lookup tool, can't even be saved.

Both symptoms have one cause. The resort runs a self-hosted Claude Managed Agents server, where web tools are off after installation until a server setting enables them. Until then, the result depends on how the agent is defined:

- An agent with the default toolset runs without web tools, and no error is reported.
- An agent that names a web tool and leaves that tool on can't be saved.

The developer should set up web tools on the server, ideally before creating agents that use them. The server's inference provider needs checking as well, because web tools, like fast mode, also depend on it.